Allowlisting and denylisting are both part of the MCP connector, the beta feature that attaches remote Model Context Protocol (MCP) servers to Claude's Messages API. An allowlist enables only the tools a developer picks, while a denylist excludes unwanted tools. A third choice is to enable everything the server offers. Beyond these selections, single tools can receive custom settings of their own.